**My active profile stopped being used after the SDK upgrade**

*A machine has workload identity federation variables set plus an active profile on disk. I thought the profile took priority, but the upgraded Claude API client ignores it.*

The order changed. When no credential is passed in code, Python SDK v2 and TypeScript SDK v1 (API version `2026-10-21`) rank the federation variables above the active profile on disk.

Your memory matches the earlier releases. TypeScript v0 checked the active profile before the federation variables. Python v1 did the same under two conditions: `ANTHROPIC_CONFIG_DIR` was set, or an `active_config` file existed.

To stay on the profile, name it in `ANTHROPIC_PROFILE`, which ranks ahead of the federation variables. `ANTHROPIC_API_KEY` and `ANTHROPIC_AUTH_TOKEN` still come before it.